When repurposed copy turns out to be pitched at the wrong readers, for example too technical for everyday users, no line-by-line list of edits is required. Describing the intended audience is enough, since Claude on Claude.ai can move writing between technical, professional and general styles and work out the specific changes itself. The tool for this is a follow-up prompt in the same conversation, sent after reviewing the first draft, that asks Claude to adjust tone and complexity for that audience.